**`store.connect_timeout_seconds`** is a Claude apps gateway config key added in Claude Code 2.1.274. It lengthens the timeout for connecting to the gateway's Postgres database, which defaults to 5 seconds. If the database is unreachable, the boot error now points to `store.postgres_url` and the configured timeout. Version 2.1.274 also made the gateway try its first Postgres connection up to three times before exiting, so a database that becomes reachable a few seconds late no longer fails the boot.